An interactive session in your terminal is the place to have Claude Code draft auto mode's trusted repos, buckets, and domains with `/auto-mode-setup`. A cloud session won't run the command. It also doesn't report it as an unknown command; what you see in a cloud session is the line `/auto-mode-setup isn't available in this environment.`